`scheduler:read` and `scheduler:read:admin` are Zoom classic OAuth scopes that share the description "View scheduler" in the Zoom plugin's oauth skill (anthropics/knowledge-work-plugins). Their associated APIs are identical: List schedules, Get schedules, List scheduled events, Get scheduled events, List availability, Get availability, Get scheduled event attendee, Get user, List team, get routing response and Report analytics.